**Q: I work mostly in Blueprint nodes, while my teammate writes C++. Before we split up a Zoom meeting feature in Unreal, will Zoom's reference tell us which methods each of us can call, or do we find out by trial and error?**

The reference spells it out. According to the Unreal Reference Map in the Zoom plugin for Claude (part of Anthropic's knowledge-work-plugins repository), Zoom's API reference for the Meeting SDK for Unreal explicitly documents method availability across the C++ and Blueprint wrappers, the two layers through which Unreal developers reach the base Meeting SDK. The map also says that the reference lists many wrapper interfaces and controllers.

You can each check the methods you plan to use at https://marketplacefront.zoom.us/sdk/meeting/unreal/MSDKUnrealSDKreferencedocs.html before dividing the work.